**Q: I follow my Claude Code sessions through Remote Control, and when Claude hands work to a subagent I only see a status. Is there any way to watch what it's actually doing?**

It depends on whether the subagent runs in the foreground or the background. Claude Code 2.1.251 (August 28, 2026) added live streaming of a foreground subagent's tool calls and their results to Remote Control clients. Background subagents were not included in that change and still showed status only. Background is the default for subagents, so a status-only view is what that release gave you unless the subagent ran in the foreground.